**Where the short- versus long-term split comes from**

Separating short-term from long-term unrealized gains and losses takes lot-level detail: what each lot cost, how long it has been held, and its unrealized gain or loss. A custodian's tax lots provide all three. The custodian's positions, for their part, provide the holdings with quantity and market value. That is how the portfolio-rebalance-review skill in Anthropic's Claude for Financial Advisors plugin divides the data whenever the custodian is the routed system, meaning the one the review pulls from.